Stub executables and an isolated environment are how the verify skill in anthropics/claude-agent-sdk-python tests the repository's build scripts safely. Stand-in versions of `curl`, `bash` and `powershell` go on a temporary `PATH`, and the script under test runs under `env -i` with an isolated `HOME`. With that isolation in place, the function `find_installed_cli()` cannot discover the real `claude` binary and copy it into `src/claude_agent_sdk/_bundled/`.